**Which of the workshop's mock tools line up with a wiki, a CRM and a ticket tracker?**

Three of the tools that the Claude Agent SDK workshop suggests swapping first cover those systems. For wiki content, `search_knowledge_base` can be connected to the Notion API, the Confluence API or an internal wiki search. For customer records, `lookup_customer` can be connected to Salesforce, HubSpot or your own CRM. For tickets, `get_ticket` can be connected to Zendesk, Linear or Jira. All three ship as mocks that read static JSON, so you write the integration yourself: replace the body of the Python `@tool` function with a call to the service, and keep its name, description and input schema unchanged.